# Credential audit notes: what each way of calling Claude Platform can do

An audit of who can change what should account for several permissions that moved in December 2026 and January 2027.

**API keys in a Claude Console organization.** The default narrowed on January 7, 2027, when API keys stopped being able to perform sensitive actions such as inviting members. An exception matters for the audit. For most organizations whose keys had recently carried out sensitive actions, Anthropic switched on a setting that still permits them, so that running scripts wouldn't fail. That setting lets API keys manage admins too, so ask an admin to check it.

**Access tokens.** For sensitive actions in a Claude Console organization, an access token is what replaces the API key. A script that invites members should move to one.

**Enterprise Admin API keys with `write:claude_tag`.** These keys gained reach on December 22, 2026. On that date the Claude Tag API added endpoints for a Claude Tag Bundle's service credentials and for its allowed or blocked domains, and existing keys with the `write:claude_tag` scope can make those changes. The endpoints launched in beta for Claude Enterprise organizations, and requests need the `experimental-claude-tag-2026-10-21` beta header. List the keys that hold this scope.

**App Attest in iOS and macOS apps.** Apps on these two platforms that use App Attest became able to call Claude Opus 5.6 and Claude Fable models on January 5, 2027. Those models require 30-day data retention. When an app uses one of them, its developer should check the App Store privacy details.